**vidiq-get-started**

`vidiq-get-started` is the setup and troubleshooting component of the vidIQ plugin for Claude. It connects vidIQ MCP, which the plugin's `vidiq-mcp-specialist` uses for its research. It also checks channels and credits, troubleshoots errors, recovers jobs, and chooses a workflow. The plugin's listing in the Claude plugin marketplace recommends it for setup, for connection or capability checks, and for account or job problems.